A computer science student named Hana has a free summer and wants to help with the Model Context Protocol (MCP), though she knows nobody in the project and has no idea which tasks are open. The MCP project lays out three starting steps. First, she joins Discord, where contributors talk about the protocol and where the working groups and interest groups that organize protocol work are represented. Second, she picks the working group or Discord channel that covers her area, falling back to `#general` if none fits. Third, she looks up the leads, who are named on each group's page, and posts what she wants to work on in the group's channel. If she has no task in mind yet, she can read the open issues of the specification repository (github.com/modelcontextprotocol/modelcontextprotocol) or ask in the group's channel what needs doing.